Support staff at a company that sells mentoring software have a canned answer for customers whose Claude course import returns 404: make a new key. It fixes some accounts and does nothing for others.

The import reads Claude Academy enrollments through the Admin API call `GET /v1/organizations/academy/enrollments`, where two different causes produce the same 404.

1. The key is for a parent organization. Here a new key helps, provided it is created in claude.ai in the organization whose enrollments are wanted.
2. The organization has HIPAA readiness enabled. The endpoint isn't available to such an organization, and there is no solution.

Because the two errors can't be told apart, the developer should rewrite the troubleshooting step to check both causes. For a customer in the second group, the software should report that the import is unavailable instead of asking for another key.